**Q: What is Honk's architecture, and is the agent locked to a fixed list of tools?**

Niklas Gustavsson, Spotify's Chief Architect and VP of Engineering, describes Honk, Spotify's coding agent tool, as architecturally fairly simple: it is the Claude Agent SDK running in a Kubernetes pod, with access to a set of tools.

The fixed list belonged to earlier versions. Prior to V2, the tools were predefined, an allowlisted set that Spotify trusted to give to the agent. Gustavsson told Boris Cherny in their Office Hours conversation that users can now add their own tools, which means the agent can use any of Spotify's internal tools.